Ravi's server watches a busy log file. In testing, a file change sometimes fires the instant a client subscribes, so the update goes out before the client has been told that its subscription exists.

The Model Context Protocol (MCP), version 2026-07-28, fixes the order. After a client opens a notification stream with `subscriptions/listen`, the server MUST send `notifications/subscriptions/acknowledged` as the first message of that subscription. It carries the subscription's ID in `_meta` under `io.modelcontextprotocol/subscriptionId`. The server MUST NOT send any notification on the subscription before it, so Ravi's server sends no update until the acknowledgment is out.

On stdio, every subscription shares one channel, and the ordering applies per subscription ID rather than per channel. Messages belonging to other subscriptions MAY be interleaved before the acknowledgment, so Ravi does not need to pause them.